**Troubleshooting: Claude for M365 reports a timeout and Office is still frozen**

*Symptom.* Claude for M365 says that a step timed out, or you pressed Stop, yet Excel, PowerPoint, or Word remains unresponsive.

*Cause.* A timeout means Claude gave up waiting for Office. It does not mean Office gave up on the step. Neither a timeout nor Stop ends an operation that Office has already started, so the app stays busy with it. Claude allows 30 seconds for a text edit in Word and 90 seconds for a step in which it runs code. Other steps, writing cells among them, get 2 minutes on the web and 5 minutes in the desktop apps. A heavy step can run longer than these waits.

*Recovery.*

1. Wait until Office responds.
2. Save the file.
3. Ask Claude for a smaller step than the one that timed out.

*Prevention.* Leave the app alone while Claude works. Clicking, typing, editing, running macros, and starting a data refresh should all wait until the step has finished. When a refresh is already in progress, either let it complete or end it with Esc or Stop Refresh. Office may ask whether to keep running the add-in; choose to continue.

The way a request is written matters too. Name the sheet and range that the task involves, or copy the sheets you need into a new workbook so that Claude has only the relevant material. Break a big job into smaller requests and send them one step at a time. For example, ask for changes to one named sheet first, and ask about the next sheet after that step completes.